**Which command in Claude's Marketing plugin gives me a whole campaign brief?**

Use `/campaign-plan`. This command ships with the Marketing plugin and generates a full campaign brief covering objectives, audience, messaging, channel strategy, a content calendar, and success metrics. It is meant as a starting point, and it comes already structured around objective, audience, message, and metrics, so you don't need to design an outline first. When your admin manages plugins and Marketing isn't available yet, you can still get a brief in Claude Cowork by writing a plain prompt that lists the sections you want.